`contentType` and `codec` are audio parameters passed to `client.setAudioParams` in the `@zoom/rtms` SDK. The partner-built Zoom plugin's RTMS SDK Quickstart lists two values for `contentType`: 1 is RTP and 2 is RAW_AUDIO. It lists four for `codec`: 1 is L16 (PCM), 2 is G.711, 3 is G.722 and 4 is OPUS. OPUS is marked as the default codec.

```javascript
client.setAudioParams({
  contentType: 2,    // RAW_AUDIO
  codec: 4,          // OPUS (default)
  sampleRate: 3,
  channel: 2,
  dataOpt: 2,
  duration: 20,
  frameSize: 960
});
```